**Q: If NVIDIA OpenShell filters HTTPS requests by method and path, it has to be decrypting them, so it can see the session token too. Have I got that right?**

You have. In the OpenShell demo for Claude Managed Agents in anthropics/claude-quickstarts, OpenShell decrypts the sandbox's HTTPS requests to `api.anthropic.com` in order to read each method and path, then re-encrypts them on the way to Anthropic. It therefore sees the session token, the per-session credential that each worker receives in place of the environment key.

The tools in the sandbox accept this because they trust OpenShell's certificate. OpenShell sets `SSL_CERT_FILE` and equivalents in the sandbox, and `ant`, `curl`, and `git` pick up the certificate through them.